**Notebook and script compared: the two parts of the ElevenLabs <> Claude cookbook**

Anthropic's `claude-cookbooks` repository offers two routes into building a low-latency voice assistant with ElevenLabs and Claude. One teaches the techniques and the other is a working assistant.

| | Low Latency Voice Assistant Notebook | WebSocket Streaming Script |
|---|---|---|
| Form | Interactive, step-by-step tutorial | `stream_voice_assistant_websocket.py` |
| Purpose | Demonstrates optimization techniques that minimize latency through streaming | Described by the cookbook as a production-ready conversational voice assistant |
| Recommended position | After environment setup | After the notebook |

The notebook moves through the pipeline one stage at a time. It covers speech-to-text transcription with ElevenLabs, generating Claude responses while measuring latency, the way streaming cuts time-to-first-token (the wait until the first part of a response appears), and streamed text-to-speech for faster audio playback. Performance metrics and comparisons accompany each step to show the impact of every optimization. The notebook also weighs the tradeoffs between different streaming approaches and explains why WebSocket streaming provides the best balance of latency and quality.

The script uses that WebSocket approach. The cookbook credits it with continuous microphone input, gapless audio playback and the lowest possible latency using WebSocket streaming, and it lists four implementations that the script demonstrates:

- Real-time microphone recording with sounddevice.
- Continuous conversation with context retention.
- WebSocket-based streaming for minimal latency.
- A custom audio queue for seamless playback.

A reader who wants measurements and reasoning will find them in the notebook, while the script gives a fully functional assistant to speak with.